An older project-tracking bot lists its permitted remote tools inside each server entry, under `tool_configuration`, and sends the beta header `mcp-client-2025-04-04`. Its new maintainer wants separate settings per tool. That header is the deprecated version of the Claude API's MCP connector, which links the Messages API to remote Model Context Protocol servers.

Migration has two parts. She changes the header to `mcp-client-2025-11-20`, and she moves tool configuration out of the `mcp_servers` definition into an MCPToolset object in the `tools` array. For a server named `example-mcp`, an old `allowed_tools` list becomes:

```json
"tools": [
  {
    "type": "mcp_toolset",
    "mcp_server_name": "example-mcp",
    "default_config": {"enabled": false},
    "configs": {
      "tool1": {"enabled": true},
      "tool2": {"enabled": true}
    }
  }
]
```

This entry disables tools by default and enables two of them. Besides allowlisting, the new pattern supports denylisting and per-tool configuration.